**`/mcp` for re-authenticating an MCP server in Claude Code**

`/mcp` is the Claude Code command to run when a Model Context Protocol (MCP) server has to be re-authenticated. Two messages point to it. `MCP server "<name>" needs you to sign in again (run /mcp to re-authenticate)` appears when the server wants a fresh sign-in. `MCP server "<name>" needs additional permissions (scope: "<scope>") — run /mcp to re-authenticate` appears when it wants an extra scope, which the message names.